A row 9 placeholder in the Compliance API's daily Security posture check is the stand-in you store when the newest stored activity is `attested`, `changed`, or `renewed` with `accepted_risk`, while the endpoint's entry has `attestation` `null` and a `status` of `passed`, `matches_profile`, or `exceeds_baseline`. One way of resolving it calls for a person. When it resolves because the attestation shows as `failed_check_accepted_risk`, flag it for review once, since the risk is in effect.